**A Claude Agent SDK agent is a process**

A Claude Agent SDK agent is a process, meaning, in Python, a running interpreter with the SDK loaded. In-process SDKs such as the OpenAI Agents SDK and Google ADK work differently: there, an agent is an object you instantiate inside your web server. The process model has two consequences. Isolation is trivial, since one container equals one blast radius. Hosting, however, becomes a distributed-systems problem rather than a pip install problem.